**Leadership wants to know what we're getting for our Claude Enterprise spend, not just the total. And could I use the same tool to rank employees?**

Smart reports answer the first question. Analytics in Claude Enterprise tells you how much each team spends, while a smart report shows what the spend is producing. You scope the report to a team, a date range and the products you want included. Claude then reviews a sample of transcripts and breaks the spend down by workstream and by output type. The amounts are at list price.

On ranking employees, the answer is no. Smart reports are designed to help you understand adoption and plan investment, and they are not meant for evaluating individual performance.